The **Chat** and **Cowork** options are two choices in Claude's message box on accounts with the legacy Cowork setup, and selecting **Cowork** starts a session in which Claude works through the steps toward a described outcome. Both options can be hidden in cases such as these: Chat and Cowork have been combined for the account, the conversation is an incognito chat, the organization has turned Cowork off, or the **Cowork in the cloud** setting is off for that user. The last case concerns the web and mobile on Team and Enterprise plans.